A developer maintaining a meeting-notes summarizer plans to switch its model to `claude-opus-5-6` on Claude Platform on AWS. Her organization already has an agreement with Anthropic that its data is not retained, and she assumes a one-line model change leaves that untouched.

That agreement is a Zero Data Retention (ZDR) arrangement, and it might not apply to every model. Claude Opus 5.6 is a Covered Model, a category that requires 30-day data retention unless the organization qualifies to use such models under ZDR. Before calling Claude Opus 5.6, she should check that the arrangement covers it by asking the organization's Anthropic account representative whether it qualifies. If the answer is no, workloads that need ZDR can stay on a model that does not carry the 30-day requirement.